A user who has only partial information about a lead, such as a name, a company, a LinkedIn URL, an email or a loose description like "CEO of Figma", can turn it into a full contact card. That card lists title, location, phone, email, company details and suggested next actions, and search serves as the fallback if no exact match is found. In the Apollo plugin for Claude Code and Cowork, the skill that does this is `/apollo:enrich-lead`.